A platform engineer at an insurance firm pulls his organization's plugin usage from the Claude API and finds a busy row named `third-party`. He searches the internal catalog for it and finds nothing, and he starts wondering who installed it.

Nobody did. In results from `GET /v1/organizations/analytics/plugins`, the Get Plugin Usage endpoint (it needs an API key with the `read:analytics` scope), the `plugin_name` value `third-party` is an aggregate bucket. It gathers plugin activity, from any surface, that arrived without a plugin name because the reporting client did not provide one.

The label does not mean that all of the activity comes from outside vendors. His organization's own plugins can contribute both to their named rows and to `third-party`, so an in-house plugin's named row may not hold all of its activity. His report should present the row as unnamed plugin activity.